**Back-end unlink versus Console unlink: the email difference**

A back-end unlink in Linked billing (Claude Platform OAuth, beta), made through `auth.claude.com` or through the Claude API, prompts Anthropic to email the Admin and Billing members of the customer's organization. A Console unlink triggers no such email. Anthropic doesn't guarantee that the message is sent or delivered even on the back-end routes, so notify the customer yourself every time you unlink them.